**Q: An opportunity with an empty `LastActivityDate` just gets skipped in crm-autopilot's stale-deal check for lack of data, doesn't it?**

No, the skill reads it the opposite way. On a Salesforce Opportunity, `LastActivityDate` is set by completed Tasks and Events, and it is null on a record that has never had any activity logged. The `crm-autopilot` skill in Anthropic's small-business plugin uses this field for stale-deal detection, and its instruction is to treat null as the quietest deal, not as "no data". An opportunity with no logged activity ever therefore counts as quieter than one whose date is merely old.